Every time a new team joins, Priya, who runs the internal platform group at a logistics company, repeats the same clicks in Claude Console. She invites each person, creates a workspace, adds members, checks which API keys exist, and sets up an identity for CI. By the sixth team she can no longer say who was added when.

The Admin API fits this job. It exposes these Console organization controls as REST endpoints under `/v1/organizations`: inviting users, setting roles, creating workspaces and adding members, auditing API keys, provisioning service accounts, and reading rate limits. Doing the work by hand leaves no record and doesn't scale past a few teams. The API calls that Priya writes once run unchanged in a provisioning script or a scheduled audit job. The Python SDK wraps them as `client.beta.organization`. The Admin API isn't available for individual accounts.